You can't tell whether Claude or another AI analyzed data correctly unless you already hold the right answers. For that reason, a trial of AI data analysis should pair the original, messy input with the findings you produced on your own. In Claude Academy's Claude 101 example, a program director named Rio has both for last quarter: he knows exactly what his manual analysis showed, and he still has the raw data from before he started. That pair is his test case.